The stop reason `schema_enforcement_failed` was introduced on December 21, 2026. It reports that Claude's output didn't match the schema the developer supplied. Only responses that use structured outputs or strict tool calls are affected, on models later than Claude 5.5, and it occurs in rare cases. Anthropic asked developers to do two things before switching models: handle `schema_enforcement_failed` in their code and update their SDK.